**Counting days between two dates**

Argument order matters when computing a difference in days, because Snowflake places the start date before the end date while BigQuery, Databricks and MySQL place the end date first. Snowflake's call, which also leads with the unit, is `DATEDIFF(DAY, start_date, end_date)`. MySQL and Databricks/Spark SQL both use `DATEDIFF(end_date, start_date)`, and BigQuery uses `DATE_DIFF(end_date, start_date, DAY)`. In PostgreSQL/Redshift the expression is `DATE_PART('day', end_date - start_date)`. The data plugin in Anthropic's knowledge-work-plugins repository lists these in `references/sql-dialects.md` under its data-context-extractor skill.